**Failed requests with no trace in the gateway's log or audit events**

A developer may report failing requests after sign-in while the Claude apps gateway shows neither a log line nor an audit event for them. That silence is consistent with requests rejected for oversized headers, because the gateway records nothing when it turns those away. The situation can arise for a developer who belongs to many identity provider groups. The status code returned in this case is `431`.